The mid-tier leg of the model × effort walk, replayed on a measured frontier-hard Claude migration, ends the cost search in two moves. Starting from the incumbent, the passing tier-and-effort pairing whose cost must be beaten, the walk steps down to the mid tier at low effort. The actual program never ran that probe, although it was projected cheaper than the cells the program did run. On a fail there, the walk steps right to the mid tier at medium effort. The program did run that cell: it cost less than the incumbent and failed badly. The walk stops at that point.